**My plan was to keep every layer of our Claude Tag configuration in scripts, organization defaults included. Doable?**

Only for two of the three layers. The Claude Tag API (in beta, for Claude Enterprise organizations only) writes settings for Slack channels and Slack workspaces. The broadest level, your organization's Slack defaults, is not changed through the API.

Those defaults belong to an organization owner, who edits them in claude.ai. Most of them are on the **Slack** page of the Claude Tag admin settings, at https://claude.ai/admin-settings/claude-tag/channels/slack. They still affect what your scripts manage, because a channel or workspace that leaves a setting such as `model` unset can inherit it from the defaults. Plan a manual step for the owner whenever a default needs to change.